**Validating a form before it is submitted**

A university library is building a web form in which staff paste the URL paths that Claude may read on a database site. One tester cleared the box, which sent an empty list, and another pasted 130 lines. Both got a `400` with no error code, so the form had nothing helpful to display.

The form writes domain entries, the allow or block rules of a Bundle, through the Claude Tag API (beta, Claude Enterprise organizations only). Each list in an entry's `match` object must hold 1–100 items, and each path pattern (an RE2 regular expression) must be 1–1,024 bytes. A request outside either limit returns `400` with no error code. The form can check both limits itself and show its own message:

```python
def valid(path_patterns):
    return 1 <= len(path_patterns) <= 100 and all(
        1 <= len(p.encode()) <= 1024 for p in path_patterns
    )
```

The pattern limit counts bytes, so this Python check encodes each pattern before measuring.